Editing SSO, managing domains, changing the IP allowlist or session settings, creating and editing groups and roles, and configuring provisioning in a Claude Enterprise organization can all be delegated to a member with the "Custom" role. One custom role permission covers these tasks: Identity & Access at "Can manage," which belongs only with trusted security and IT administrators because holders can widen their own access. Its "Can view" level is read-only and displays SSO and SAML configuration, verified domains, domain memberships, the IP allowlist, session settings, provisioning settings, and the definitions of groups and roles.